# How to tune a Claude Tag pilot channel from its Configure page

Claude Tag, which puts Claude in Slack channels on Team and Enterprise plans, has a Configure page for a channel. Anyone in the channel who also belongs to your Claude organization can use it.

1. **Open the page.** Click the Configure link in the footer of a Claude reply (outside channels shared across an Enterprise Grid), or send `@Claude !configure` to get the link.

2. **Write the Channel instructions.** This is standing guidance that Claude Tag reads in every session in the channel. A few plain sentences are enough. A pilot channel might use:

   ```
   Keep answers short and cite the dashboard you used. Only take on reporting questions for this team. Route anything about customer contracts to a human. Never touch production configs.
   ```

3. **Choose How Claude participates.** The choice affects cost. When Claude Tag follows every message, it starts more working sessions on its own and uses more budget than it would in a mention-only channel, although reading the channel isn't billed. For a busy channel that gets little value from unprompted help, pick **Only when @-mentioned** before touching the spend limit.

4. **Check the rest of the page.** Connections and allowed domains appear read-only. Members can add plugins, and the channel's routines are listed.

**If nothing is editable:** an admin may have set **Channel member edits** to **Block**. That makes the entire page read-only for members, including How Claude participates. An assigned channel manager can still edit the instructions and the default model and change How Claude participates, so take the request to that person.